**Q: Checking my understanding: with Square, the content-strategy skill needs a location ID before it can get any orders, correct?**

Correct. The content-strategy skill in Anthropic's Small Business plugin notes that Square requires a location ID first. Claude discovers the available locations with this call:

```
make_api_request(service="locations", method="list")
```

Once the locations are known, Claude fetches orders for each location. The orders supply the sales data the skill analyzes for its 30-day content brief, covering the last 90 days, or the full history when less than that exists. Square needs no business profile setup, unlike QuickBooks, but the location lookup has to come before the order fetch.